Rate limits stay where they are, API prices don't move, and models behave as before when an eligible organization adopts Zero Data Retention with a bucket it owns. Anthropic adds no fee for the arrangement. The cost to expect comes from the organization's cloud provider, which charges as usual for the storage, with reads, writes, and data egress included. This is the billing picture for Enterprise Frontier Safeguards (EFS), currently in beta.